**Seeing which organization webhook endpoints are enabled, in Python**

To review where Anthropic sends your organization's events and whether each destination is `enabled` or `disabled`, loop over the registered endpoints and print their ID, URL, and state. Put an Admin API key in `ANTHROPIC_API_KEY` before creating the client. In Anthropic's Python SDK, the method for this Claude API beta feature is `list()` under `client.beta.organization.webhooks`:

```python
import anthropic

client = anthropic.Anthropic()

for endpoint in client.beta.organization.webhooks.list():
    print(endpoint.id, endpoint.url, endpoint.state)
```